**A conversation that runs for days**

Marta translates technical manuals in Claude Desktop. Every afternoon she asks for a recap of her long conversation, copies it and pastes it into a fresh one, because she worries that the conversation will outgrow what the model can hold.

Claude Desktop already does this job. Sessions in both the Claude tab and the Code tab use compaction to keep a long conversation within the model's context window, the number of tokens the model can take in. To compact, the session sends one request asking the model to summarize the conversation so far, then continues from that summary.

If Marta's employer routes Claude Desktop through an LLM gateway, compaction depends on that gateway. It has to stream responses, return the provider's `usage` object, and forward errors unchanged.